A newsletter platform's agent can schedule a campaign, and an editor signs off first. The developer needs the order of steps once the editor clicks yes or no.

Claude Managed Agents marks such a call with `evaluated_permission` of `"ask"` on the `agent.custom_tool_use` event, the request to run a client-side function. Get the decision, then send `user.tool_confirmation` first, whichever way it went. Run the tool and send `user.custom_tool_result` only after an approval. This Python code (`anthropic` 2.19.0 or later) uses two helpers that you write:

```python
approved = approved_by_user(event.name, event.input)
client.beta.sessions.events.send(session.id, events=[{
    "type": "user.tool_confirmation",
    "tool_use_id": event.id,
    "result": "allow" if approved else "deny",
}])
if approved:
    client.beta.sessions.events.send(session.id, events=[{
        "type": "user.custom_tool_result",
        "custom_tool_use_id": event.id,
        "content": [{"type": "text", "text": call_tool(event.name, event.input)}],
    }])
```

A refusal therefore sends one event, and an approval sends two.